A company sells a writing assistant built on Claude to many customers. All calls leave from one backend, and the developer wants a platform-side way to say whom a given request belongs to.

User Profiles on Claude Platform address this. A profile can be created, updated and deleted, and a request can be attributed to a profile from the Claude SDKs. For the writing assistant, that means creating a profile, attributing the relevant requests to it, updating it as details change, and deleting it when it is no longer wanted.

The User Profiles documentation on platform.claude.com explains who needs profiles, which is the first thing to confirm. It also has create and attribution code for each SDK, plus update and delete code. Each cloud platform has its own rules for user profiles, so a company reaching Claude through a cloud platform should read that platform's rules before designing around them.